A compile error stops Rafael's build. He wrote one logger for the creation and removal of his agent's separate working copies, assumed both events supply a path, and TypeScript says the property does not exist on one of them.

The two worktree hook inputs in the TypeScript Claude Agent SDK carry different fields. `WorktreeCreateHookInput`, for the `"WorktreeCreate"` event, has a `name` string. `WorktreeRemoveHookInput`, for `"WorktreeRemove"`, has a `worktree_path` string. Checking `hook_event_name` first lets his callback read the right one:

```typescript
function describe(input: WorktreeCreateHookInput | WorktreeRemoveHookInput) {
  return input.hook_event_name === "WorktreeCreate"
    ? `create ${input.name}`
    : `remove ${input.worktree_path}`;
}
```

Both types extend `BaseHookInput`, the set of fields that hook inputs share, but the create input declares no `worktree_path` and the remove input declares no `name`.